`https://zoom.us/oauth/token` is the endpoint where a Zoom OAuth authorization code is exchanged for tokens. The Zoom plugin's OAuth guide for Zoom MCP shows the call, with the client ID and client secret passed through `-u`:

```bash
curl -X POST https://zoom.us/oauth/token \
  -u "CLIENT_ID:CLIENT_SECRET" \
  -d "grant_type=authorization_code&code=CODE&redirect_uri=REDIRECT_URI"
```

The response returns an `access_token` and a `refresh_token`, and both are stored.